**Checking a JWT that the Zoom Meeting SDK rejects on Windows**

A JWT used to authenticate with the Zoom Meeting SDK for Windows can be wrong in several ways. It may not have been generated correctly with the SDK Key and Secret. Its `iat` and `exp` times may be off. The meeting number inside it may differ from the one in the join request. These are the checks that the Zoom plugin's Windows reference in Anthropic's knowledge-work-plugins repository gives for an invalid token, which shows up as `SDKAuth` returning `AUTHRET_JWTTOKENWRONG`.